**`remaining` prevents a reset to `total`**

`remaining` exists because the server has no memory of task budget spent before a client-side compaction. A task budget is the advisory token allowance set in `output_config.task_budget` on the Claude API (beta header `task-budgets-2026-03-13`), and client-side compaction means your own code summarizing or rewriting the message history between requests. Leave the field out after such a rewrite and the countdown resets to `total` instead of continuing from where it stood. Server-side compaction is a different case: during a turn it does not reset the budget, and tokens consumed earlier in that turn still count.